Three outcomes are possible when Claude Opus 4.1 or Opus 4.5 code sends the deprecated `output_format` parameter to Claude Opus 5.6. A Pydantic model given to `stream()` or `parse()` keeps working unchanged and without a beta header, since the Python SDK converts it to `output_config`. A schema dictionary makes Python SDK v1.0 and later raise a `TypeError`. Placing it in the request body without the `structured-outputs-2025-11-13` beta header yields a 400 error. The current home for a structured outputs format is `output_config.format`.